**Q: Half our MCP connection events from Claude Code list the plugin as "third-party". How can I tell those plugins apart, and does Anthropic receive these plugin fields?**

When `is_plugin` is `true` on the OpenTelemetry event `claude_code.mcp_server_connection`, Claude Code adds two attributes. `plugin.name` is the literal string `"third-party"` for third-party plugins unless `OTEL_LOG_TOOL_DETAILS=1` is set, while plugins from official Anthropic marketplaces and the built-in bundle are identified by name. `plugin_id_hash` is a stable hash of the plugin name and marketplace.

Group by `plugin_id_hash` to separate plugins without exposing their names, or set `OTEL_LOG_TOOL_DETAILS=1` to see the real names. Both `plugin_id_hash` and `plugin.name` flow to your own monitoring backend and are not sent to Anthropic.